Slow CAD operations mean a parameter sweep cannot be handled as one blocking call; it is a long batch, and the user should see progress while it runs. Along the way, geometry at the edge of a parameter range may fail to regenerate, which counts as expected and is reported variant by variant while the rest of the batch continues. Both behaviors are specified in design-space-explore, the Autodesk Fusion skill of Anthropic's Claude for Manufacturing plugin.